**Last I checked, you had to set `ENABLE_TOOL_SEARCH` by hand to get tool search on Google Cloud's Agent Platform. Still the case?**

That was true before Claude Code v2.1.221, when the Claude Agent SDK disabled tool search (on-demand loading of tool definitions) for all models on Google Cloud's Agent Platform unless you set `ENABLE_TOOL_SEARCH`. The SDK now decides by model generation. For Claude Opus 4.5, Sonnet 4.5, Haiku 4.5, and later models, tool search is on by default. For earlier Agent Platform models, the SDK loads tool definitions upfront, since the serving stacks for those models reject the beta header that tool search requires. Setting `ENABLE_TOOL_SEARCH` can't override the upfront loading on those earlier models.